Adam Ward, a field marketer at Anthropic, used to brief the sales team through a 15-minute stand-up on Monday mornings, before he built a weekly digest with Claude Code. He spent Sunday evenings collating updates from across the business into slides, presented them live in the meeting, and shared the deck in Slack. By his account in an August 24, 2026 article, the routine couldn't keep up once he was supporting multiple sales teams.